# Troubleshooting: empty charts in an SSH or WSL HTML preview

**Symptom.** In Claude Desktop's Code tab, you click a link to an HTML file in Claude's reply during an SSH or WSL session. The Browser pane previews the file, but charts or tables are blank. HTML is the file type that these sessions preview from a link; a local session opens HTML, PDF, and video links.

**First step.** Read the notice above the preview. If you dismissed it, reopen the file and it returns.

**Case 1: the notice says that scripts don't run.**

1. Update Desktop, then open the file again. These previews didn't run scripts before v4.23118.0.
2. If Desktop is current and the notice remains, restart Desktop.
3. If it persists after the restart, your organization may have turned scripts off. Ask your administrator.

An administrator does that with the `disableRemotePreviewScripts` managed setting, and users should restart Desktop afterward so that it applies. Once it's in effect, anything drawn by a script stays empty in the Browser pane, and the file pane displays HTML as code with `HTML preview isn’t available here, so this file is shown as code.` When Desktop picks up the setting before the restart, previews that are running scripts close with a message that begins `This preview closed because scripts are turned off for previews.`

**Case 2: the notice doesn't mention scripts.** An example is `Parts may be missing here`. Scripts written inside the file do run, but a chart that fetches its library from the web stays empty. If the notice offers an **Export** button, select it and open the saved copy in your own browser, which loads web content.